**Q: I'm new to this. Am I right that a community MCP running locally stops working when that computer is switched off?**

Yes. The access ladder in the Claude for Manufacturing plugin's custom-connector skill checks a community MCP server's transport, meaning whether it connects over local `stdio` or remotely, for exactly this reason: a `stdio` server only reaches the session while the machine running it is on. The Tier 2 evaluation asks a related question as well, which is where the server runs and who hosts it. The options it names are the customer's machine, the customer's server, or the publisher's cloud, and the answer decides who sees the data.